**How do I block a tool while a skill is active?**

*I want Claude Code to be unable to use certain tools during one of my Agent Skills. I tried leaving them out of `allowed-tools`, and Claude can still reach them.*

You need a different field, `disallowed-tools`. It is a separate Claude Code frontmatter field in SKILL.md, and it removes the tools you list from the set Claude can use while the skill is active.

Omitting a tool from `allowed-tools` has no blocking effect, because that field only pre-approves tools so that Claude can skip the permission prompt. Anything it doesn't list is still available through your normal permission settings. The two fields work in opposite directions: one grants approval in advance, and the other takes tools away.